Agents 3 and 4 of the `/code-review` command, part of Anthropic's code-review plugin in anthropics/claude-plugins-official, are Opus bug agents that run in parallel. Agent 3 is told to scan for obvious bugs using only the diff, to read no extra context, to flag only significant bugs, and to leave out anything it cannot validate without looking beyond the git diff. Agent 4 is told to look for problems in the introduced code, such as security issues or incorrect logic, and only within the changed code.